Refusal responses are what Claude Platform returns when a Claude model declines a request. Such a response has fields of its own, which Anthropic documents together with when a refusal arrives. Refusals also show up in four other parts of the platform: batches, threads, compaction and Managed Agents. Anthropic describes how a refusal appears in each of the four, so code written against one of those features can be matched to the form that the refusal takes there.